**Q: Surely a sharper prompt makes each conversation cheaper? That's been my experience with single calls.**

On Anthropic's tau2-bench retail workload, a multi-turn agent with prompt caching on, wording did not set the cost per task. Two other things did: the number of turns a conversation took, and the cached prefix (the earlier content) that each turn re-reads. In the first search by the Claude API skill's `hillclimb` command, an edit that removed the request for an order ID came out cost-neutral, since the freed turn became another lookup turn. The savings came from lowering effort on Claude Opus 5 and then switching to Claude Sonnet 5, each confirmed by its mechanism in the usage data. This finding covers that one workload on those earlier models.